**We have several agent definitions in our repo and the names have drifted. How can I spot one that began life as Field monitor?**

Check the end of the frontmatter. The Field monitor quickstart for Claude Managed Agents tags its agent in `agent.md` with a `metadata` block containing a single key:

```yaml
metadata:
  template: field-monitor
```

The key is `template` and the value is `field-monitor`, lowercase with a hyphen, the same string as the quickstart's console key. It differs from the display name, which is `name: Field monitor`. If a teammate changed the `name` line and left `metadata` alone, searching your files for `template: field-monitor` will still find the agent. A copy with that block removed won't appear in such a search.